# Briefing: What Data Feeds the LSEG Equity Research Snapshot

**Subject.** `/research-equity` is a command in the LSEG Financial Analytics Plugin, a partner-built plugin in Anthropic's `anthropics/financial-services` GitHub repository. It draws on LSEG quantitative analytics, historical pricing and macroeconomic data tools to generate a comprehensive snapshot of a stock, covering consensus estimates, historical financials, price performance and macroeconomic context. It calls five tools, and four of them are described below. The fifth, `qa_historical_equity_price`, supplies one year of price history.

**What analysts expect.** `qa_ibes_consensus` is called with the ticker and period type "A" (annual) for FY1 and FY2. The measures are EPS (earnings per share), Revenue, EBITDA and DPS (dividends per share). The command keeps the median/mean estimate and also the number of analysts, the high/low range and the dispersion of estimates.

**How the company has performed.** For the last 3-5 fiscal years, `qa_company_fundamentals` is the tool from which Claude extracts revenue growth, margin trends, leverage and earnings trajectory.

**How the stock has traded lately.** Recent price action comes from `tscc_historical_pricing_summaries`, called with `interval: "P1D"` and `tenor: "3M"`. Claude pulls out daily OHLCV (open, high, low, close, volume) data, volume trends and recent momentum.

**What the economy is doing.** The call to `qa_macroeconomic` retrieves GDP (gross domestic product), CPI (the consumer price index) and the policy rate for the company's primary market. Claude then summarizes whether that economic environment is a tailwind or a headwind for the company's sector.